**How to clear the path for a developer's first upload to self-hosted Claude Managed Agents**

Suppose that a person with the `developer` role wants to upload a large document to a self-hosted Claude Managed Agents server and attach it to a session. The Files API is in preview there and works only once the server has a file store (a bucket, or a directory for servers on one host). With the store in place, follow the request through each layer.

1. **Send the beta.** The client adds `self-hosted-files-2026-12-09`, which with cURL goes in the `anthropic-beta` header. An upload without it gets a `400` error. Send this beta only to your own server, because the hosted service refuses it.
2. **Raise the proxy's size and time limits.** Uploads use `POST /v1/files`, and they can be big and slow. Any proxy on that route must accept a body of 500 MB and let one request run for 50 minutes.
3. **Change how the proxy handles the connection.** Switch buffering off for that route, and make the idle timeout longer than 10 minutes. A value of exactly 10 minutes falls short.
4. **Add authorization rules, if you run your own authorization service.** The service needs rules that cover the `file:` actions, of which `file:get` and `file:attach` are two examples.
5. **Tell the developer what they will see.** The `developer` role, like the `user` role, is limited to two groups of files: the person's own uploads, and the files of sessions that the person can read. A colleague's upload that belongs to no such session is out of reach.

After the upload, the developer can list the file, read its metadata, or delete it, but uploads can't be downloaded again.